# Standard input in Claude Code's non-interactive mode

Adding `-p` (or `--print`) to a `claude` command runs Claude Code non-interactively. In this mode Claude Code reads standard input (stdin), so it fits into a shell pipeline: data goes in through a pipe and the response can be redirected to a file. The following command hands Claude a build log and saves the explanation in `output.txt`:

```bash
cat build-error.txt | claude -p 'concisely explain the root cause of this build error' > output.txt
```

Piping also affects permissions. Content that arrives on stdin is already in front of Claude, so Claude doesn't have to run a command to fetch it. This `package.json` script relies on that to turn Claude into a typo linter. Because the shell produces the diff and pipes it in, Claude needs no Bash permission to read it:

```json
{
  "scripts": {
    "lint:claude": "git diff main | claude -p \"you are a typo linter. for each typo in this diff, report filename:line on one line and the issue on the next. return nothing else.\""
  }
}
```

The script runs with `npm run lint:claude`, and its escaped double quotes keep it portable to Windows.

Two stdin problems have opposite outcomes. Too much input is fatal: piped stdin has a 10MB cap, and going over it makes Claude Code exit with a clear error and a non-zero status. Larger content belongs in a file, with the file path mentioned in the prompt. Unreadable input is not fatal. If Claude Code can't read stdin, for instance because the process that launched it disconnected its end, it writes a warning to stderr and carries on with the prompt given on the command line.